To keep a repaired dashboard layout from regressing later, an automated Playwright test suite can check responsive behavior at real device sizes. The sizes in one worked example were iPhone SE, iPhone 12, iPad, iPad Pro and Desktop. Before that suite was written, the new styles had been checked at 320px and 512px viewports for horizontal overflow. These were the verification and testing steps of the product dashboard refactor that Claude Code performed in "Build responsive web layouts", an article Anthropic published on October 10, 2025.